**I thought Claude only speaks when you @ it. It just replied in our Slack thread to a message that didn't mention it. Is that a bug?**

That's expected behavior for Claude Tag, Claude working in a Slack workspace. An `@Claude` mention guarantees a response, but it isn't the only trigger. Once Claude has been mentioned in a thread, it follows the rest of that thread and may reply without being mentioned again. It may also respond to a message that doesn't mention it when it judges that a reply is warranted. Unmentioned replies are a judgment call, so when you need an answer for certain, include the mention.